Code Review in Claude Code optimizes for depth, which makes it more thorough and also more expensive than lighter-weight options. Anthropic names the Claude Code GitHub Action as one such lighter-weight option. The Action existed before Code Review was introduced in March 2026, and it remains open source and available.